**Defining a tool and making the first request in a manual Go tool loop**

A manual tool loop is code you write yourself around the Claude Messages API: it sends a request, runs whatever tools the model asks for, and feeds the results back. In the Anthropic Go SDK (`github.com/anthropics/anthropic-sdk-go/v2`), the setup has three parts.

The first part is the tool definition. `anthropic.ToolParam` takes a name, a description and an input schema, and the schema's properties are an ordinary Go map, so struct tags are not needed. The second part is a wrapper: the `Tools` field of a request is a slice of `ToolUnionParam`, so each `ToolParam` goes in through the union's `OfTool` field. The third part is the conversation history, a slice of `MessageParam` that starts with the user's question.

```go
client := anthropic.NewClient()

addTool := anthropic.ToolParam{
    Name:        "add",
    Description: anthropic.String("Add two integers"),
    InputSchema: anthropic.ToolInputSchemaParam{
        Properties: map[string]any{
            "a": map[string]any{"type": "integer"},
            "b": map[string]any{"type": "integer"},
        },
    },
}
tools := []anthropic.ToolUnionParam{{OfTool: &addTool}}

messages := []anthropic.MessageParam{
    anthropic.NewUserMessage(anthropic.NewTextBlock("What is 2 + 3?")),
}

for {
    resp, err := client.Messages.New(context.Background(), anthropic.MessageNewParams{
        Model:     "claude-opus-5-6",
        MaxTokens: 16000,
        Messages:  messages,
        Tools:     tools,
    })
    if err != nil {
        log.Fatal(err)
    }
    messages = append(messages, resp.ToParam())
    // inspect resp.StopReason and handle tool calls here
}
```

The request sits inside the `for` loop, which means the current history and the tool list both travel with every call. As soon as a response arrives, and before any tool call is processed, the loop records it. `resp` is a `Message`, while the history holds `MessageParam` values, and `resp.ToParam()` performs that conversion in a single call.